**Troubleshooting async tools on the Claude Messages API**

Async tools let an application answer a tool call with a `tool_result` marked `status: "running"` and send the outcome later. The symptoms below come up around the period when such a call is still running.

**Claude wrote a message and stopped without calling `wait`.**
Nothing is broken. The wait tool is for moments when Claude has nothing to do or say; when it has something to tell the user, it can say so and end its turn with no tool call. The work has not been cancelled. Once the slow tool completes, put its result in a new `user` message and send that.

**Claude called a different tool while the job was running.**
Claude had other work available. Execute those calls and answer them as usual. When the slow job has finished, include its result in whichever message you send next.

**Claude called `wait`, and no response is arriving from the API.**
None will arrive, because no request is open. `wait` is a call addressed to your application. Hold off on answering it until the slow tool finishes, then send a request with the result for `wait` and the tool's outcome.

**A job hung and the API never raised a timeout.**
The API measures no timeout for a running call and keeps no connection open while you wait. Watching the job falls to your application.

**There is no API listing of running calls.**
The API doesn't report them. It reads each call's state only from the conversation, so keep your own record of which calls still need a result.